Linked billing is an option for developers who build a product, application or tool on Claude for other people. It lets customers link their own Claude Console organization to the developer's app and pay Anthropic directly, without sharing an API key. It is offered in addition to the standard guidance for such developers, which is to use API key authentication through Claude Console or a supported cloud provider.